`/claude-api` prompts can either carry out a migration to Claude Opus 5.6 or report on it. This one has Claude migrate an existing project:

```text
/claude-api migrate this project to claude-opus-5-6
```

The next one has Claude list what would break in the move, and its second sentence tells Claude to leave the code alone:

```text
/claude-api list what breaks moving to claude-opus-5-6. Don’t edit code.
```

Both name the target by its model ID, `claude-opus-5-6`.